Yusuf, a QA engineer, keeps a notes file of prompts he retypes into Claude Code, such as a long request to rerun flaky tests. Claude Code's command history can replace it.

`Ctrl+R` starts a reverse search through previous commands, interactively. To step through entries, he uses the `Up` and `Down` arrows, or `Ctrl+P` and `Ctrl+N`.

Two cases change what the arrows do. If the input spans more than one visual row, whether wrapped or multiline, they first move the cursor inside the prompt. History navigation begins only when the cursor is on the first or last visual row and he presses again. And while he has messages queued, `Up` from the first row takes those queued messages back rather than showing history.